**The Scheduled page in Claude**

**Scheduled** is the entry you select to reach your Claude scheduled tasks, the tasks Claude runs on a recurring schedule, when you want to edit one. On the web or in Claude Desktop, it appears in the left sidebar or under **Explore**. The address claude.ai/scheduled-task also works. From there, open the task you want to change. This applies to unified Claude, where chat and Claude Cowork share a conversation, on Pro, Max, and Ultra plans and on Team and Enterprise plans where **Chat and Cowork unified** is turned on.